**Textbook passage: what a Skill's scripts settle in advance**

An Agent Skill can bundle Python scripts beside its instruction files, and a well-written script settles several questions before Claude meets them.

The first question is which route to take. In Anthropic's PDF form example, `pdf/forms.md` directs Claude to begin with `python scripts/check_fillable_fields <file.pdf>`, run from that file's directory. The outcome determines whether Claude continues with the "Fillable fields" or the "Non-fillable fields" instructions.

The second is how the script must be called. On the fillable route, `pdf/forms.md` gives the command `python ./extract_fields.py <input.pdf> <fields.json>`, again from its own directory, meaning the file `pdf/extract_fields.py`. That script loads the document through pypdf's `PdfReader` and writes the form fields out as JSON. When `len(sys.argv) != 3`, it prints a usage message and calls `sys.exit(1)`.

The third is what happens on failure. An explicit pattern places the read inside `try` and handles two exceptions:

```python
try:
    with open(path) as f:
        return f.read()
except FileNotFoundError:
    print(f"File {path} not found, creating default")
    with open(path, "w") as f:
        f.write("")
    return ""
except PermissionError:
    print(f"Cannot access {path}, using default")
    return ""
```

An absent file is created empty, an inaccessible one is reported, and both branches return `""` instead of failing.

The fourth is why a setting has its value. A self-documenting constant carries its reasoning in comments. `REQUEST_TIMEOUT = 30` is accompanied by "HTTP requests typically complete within 30 seconds" and "Longer timeout accounts for slow connections". `MAX_RETRIES = 3` is accompanied by "Three retries balances reliability versus speed" and "Most intermittent failures resolve by the second retry".